**`--capacity 1` as the setup for measuring a session's process peak**

`--capacity` caps how many sessions a Claude Code self-hosted runner runs at once, and `--capacity 1` is the setting for measuring one session's process and thread peak. Start one runner with nothing else in its container or systemd unit, on a host (the node, on Kubernetes) with no other runner. Make it the only runner in its environment, such as one created for the test, because sessions are routed to an environment and not to a runner. Hold off on starting a session until you've found the runner's cgroup directory. Self-hosted environments are in public beta on Team and Enterprise plans.